**`token_lifetime_seconds` on a federation rule**

`token_lifetime_seconds` is a field of an Anthropic federation rule, the record that lets a workload exchange a Microsoft Entra token for Claude API access. It controls how long the Anthropic access token returned by the exchange lasts, and it does not describe the Entra token. With the value below, an Azure Kubernetes Service pod receives access tokens with a 600-second lifetime, and the Anthropic SDK takes care of refreshing them.

```json
{ "token_lifetime_seconds": 600 }
```